Committing a sensitive file such as `.env` by accident is a mistake that one git plugin on claude.com says it guards against. Protection from that kind of accidental commit appears as a key feature in the marketplace listing for Commit Commands, the plugin that automates committing, pushing and pull request creation.